**Q: New to this. The Claude API returned a `traces` block when I registered my OpenTelemetry destination. What's in there?**

The `traces` object holds the destination's settings for the traces it receives, in four fields:

- `content_mode`: what the exported spans contain, for example `"metadata_only"`.
- `enabled`: a boolean that says whether the destination receives traces. When it's false, the other settings are kept.
- `endpoint_url`: the full URL that the API posts traces to. When it's `null`, the API uses the destination's top-level `endpoint_url` with `/v1/traces` appended.
- `max_content_bytes`: the most bytes of content (model prompts and responses, tool inputs and outputs) that one span can contain, or `null` if only the API's maximum applies. A `metadata_only` destination keeps this value, and it applies once `content_mode` is `content`.